**Agent SDK**

The Agent SDK is a library for embedding Claude Code in your own TypeScript or Python applications. It runs the same engine as the Claude Code CLI, with the difference that your product calls it directly. Among the ways to automate Claude Code, which also include cloud scheduled tasks on Anthropic's infrastructure and headless mode with `-p`, the Agent SDK is the one to choose when the work belongs inside your own product.